**Auditing, blocking, or transforming tool calls**

An application built on the Claude Agent SDK may need logic that acts deterministically on tool calls, for example blocking Bash commands that contain `rm -rf`. Auditing, blocking, and transforming tool calls are all jobs for hooks. They can be shell scripts brought in through the setting sources option, or callbacks handed to the `hooks` parameter. In Python, with `audit_bash` as your async callback:

```python
options = ClaudeAgentOptions(
    hooks={
        "PreToolUse": [HookMatcher(matcher="Bash", hooks=[audit_bash])]
    },
)
```